Before lunch, Kofi wants Claude Code to study an unfamiliar payments module without changing anything. After lunch he wants a batch of renames to go through with no prompt for every file.

Permission modes cover both. They control when Claude Code asks for approval, and pressing Shift+Tab cycles through them:

- `auto` auto-approves with a background safety check. It works on supported models and is available unless the organization has turned it off in managed settings.
- `manual` asks before risky edits or commands.
- `acceptEdits` lets file edits go through but still asks before running commands.
- `plan` is read-only. It proposes a plan and waits for approval.

Kofi uses `plan` for the morning's study and presses Shift+Tab until he reaches `acceptEdits` for the renames, where any command still needs his approval.